The lifecycle record for Claude Fable 5.1 (`claude-fable-5-1` on the Claude API) has three entries:

| Item | Value |
| :-- | :-- |
| Status | Active (legacy) |
| Released | September 1, 2026 |
| Retirement | Not sooner than September 1, 2027 |

The status means that the model is still available even though Claude Fable 5.2 is now the current Fable model. The retirement entry gives an earliest possible date and does not name the exact day on which the model will be retired.